**`max_attempts` in a continuation loop for Claude (Python)**

`max_attempts` is an argument of the helper below that bounds how many Claude Messages API requests are spent finishing a truncated answer. Each pass adds the response's text block to `full_response`, and the loop breaks once `stop_reason` is anything but `max_tokens`. With Resumable Messages (beta) enabled, this helper can lose text.

```python
def get_complete_response(client, prompt, max_attempts=3):
    messages = [{"role": "user", "content": prompt}]
    full_response = ""

    for _ in range(max_attempts):
        response = client.messages.create(
            model="claude-opus-5-6", messages=messages, max_tokens=4096
        )
        full_response += next(
            (block.text for block in response.content if block.type == "text"), ""
        )
        if response.stop_reason != "max_tokens":
            break
        messages = [
            {"role": "user", "content": prompt},
            {"role": "assistant", "content": full_response},
            {"role": "user", "content": "Please continue from where you left off."},
        ]

    return full_response
```